Several `error.type` values on a Claude Managed Agents dream, a research-preview memory curation job, describe trouble in the pipeline itself:

- `timeout`: the pipeline exceeded its runtime budget.
- `internal_error`: an unclassified pipeline failure occurred.
- `memory_store_org_limit_exceeded`: the organization hit its memory-store cap while the pipeline was provisioning working storage.

The documented list of dream errors is non-exhaustive, so other values are possible.